Section 15 of GPLv3, "Disclaimer of Warranty", says there is no warranty for the program, to the extent permitted by applicable law. Except when otherwise stated in writing, the copyright holders or other parties provide it "as is", without express or implied warranty, including the implied warranties of merchantability and fitness for a particular purpose. The user carries the entire risk as to quality and performance and, should the program prove defective, pays for all necessary servicing, repair or correction. THIRD_PARTY_NOTICES.md in anthropics/skills reproduces this text.